# Checklist: moving Cowork work in Claude Desktop

**You are changing the storage folder in Settings**

- Expect a copy. Claude Desktop copies your files to the folder you choose, and the old folder keeps its files.
- Keep the old folder. Projects with a folder there go on using it, so don't delete it while you need them.
- Look for name clashes. If the chosen folder already has a different file with the same name, Claude Desktop moves that existing file to a subfolder whose name starts with `Replaced files`. Check it for edits you want before deleting it.
- Check your version. Versions released before December 17, 2026 may overwrite the clashing file instead, so pick an empty folder with those.

The remaining items concern reminders, which are available where an organization deploys Claude Desktop with its own model provider. A reminder has Claude continue a Cowork task or thread at a set time.

**You are exporting, or your organization is moving your work to its own server**

- A reminder stays with its task on your computer. The export doesn't contain it, and the move doesn't carry it.
- Read the notice after the move, or the last screen of the import or export. Claude Desktop names there the reminders that you asked for.
- Ask Claude to set those reminders again.

**Your organization's ID changed and the app copied your tasks**

- Send a message in each copied task that has a reminder. Until you do, the reminder in that copy waits.